Rafael administers the computers at a coding bootcamp whose students use Claude Code through Amazon Bedrock. He wants certain content filtered out and has been asking instructors to skim transcripts by hand.

Amazon Bedrock Guardrails let him implement content filtering for Claude Code. He creates a Guardrail in the Amazon Bedrock console and publishes a version of it. If his deployment uses cross-region inference profiles, whose IDs carry prefixes such as `us.`, `eu.` or `global.`, he also enables Cross-Region inference on the Guardrail. This deserves a check, because on the Invoke API Claude Code resolves its built-in default models to cross-region inference profile IDs.

The Guardrail then has to be applied, either through a Claude apps gateway or by adding the Guardrail's identifier and version headers to `ANTHROPIC_CUSTOM_HEADERS` in the Claude Code settings file.